# The trade-off between brevity and guidance in an Agent Skill

Two pressures act on the length of an Agent Skill's `SKILL.md`, the instruction file that Claude reads once the Skill becomes relevant.

**The pressure to cut.** A loaded `SKILL.md` shares the context window with the system prompt, the conversation so far, other Skills' metadata and the request itself. That window is a public good, and every loaded token competes for it. The default assumption is that Claude is already very smart, so material it already has should be omitted. Authors test each item by asking whether Claude really needs it, whether Claude can be assumed to have it, and whether the paragraph earns its token cost.

PDF extraction shows the saving. A passage that defines PDFs, surveys libraries and mentions installing with pip runs to approximately 150 tokens. The line "Use pdfplumber for text extraction" with this Python code takes approximately 50:

```python
import pdfplumber

with pdfplumber.open("file.pdf") as pdf:
    text = pdf.pages[0].extract_text()
```

The short form relies on Claude knowing about PDFs and how libraries work.

**The pressure to add.** Skills are additions to models, and results depend on the underlying model. Wording that is perfect for Claude Opus might need more detail for Claude Haiku.

**Settling it.** Test on each model you plan to use.

| Model | Profile | Question |
|---|---|---|
| Claude Haiku | Fast, economical | Is there enough guidance? |
| Claude Sonnet | Balanced | Is the Skill clear and efficient? |
| Claude Opus | Powerful reasoning | Does it avoid over-explaining? |

When one Skill is meant for several models, aim for instructions that serve all of them well.